**I write desktop apps in Qt and heard there's a Claude plugin for that. Can I just let it review and document my QML without checking what it produces?**

There is such a plugin, but no, you shouldn't skip the checking. It is called Qt Development Skills and is listed in the Claude marketplace. It supplies what its listing calls "agentic engineering skills" for Qt software development. These include code review for Qt C++ and QML, writing QML code, and documenting Qt C++ and QML code.

The listing carries an explicit warning: "These skills use AI and can make mistakes. Always double-check the output carefully." Read over any review comments, QML code or documentation it generates before relying on them.